Suppose a team is adding semantic search to a Claude application and its text is not tied to one specialized field. It needs a general-purpose embedding model, which maps text to vectors that can be compared by meaning, and Voyage AI recommends three. If response time and spending are the main constraints, the pick is `voyage-4-lite`, which has the lowest latency and cost. A team that cares most about quality should take `voyage-4-large`. When neither concern dominates, `voyage-4` offers balanced performance between them.